**How an MCP App learns Claude's mode, style values and font**

To match Claude, a widget needs the current mode, the host's CSS custom properties and its typeface. The mode arrives as `theme`, with the value `"light"` or `"dark"`. The custom properties come in `styles.variables`, while the `@font-face` rules for Anthropic Sans, hosted at `https://assets.claude.ai`, come in `styles.css.fonts`. All three are fields of the `hostContext` object, which Claude hands to the MCP App in the `connect()` handshake.